**Q: I'd rather not pipe a script into `sh`. Are there other ways to install the Anthropic CLI?**

There are two other routes to `ant`, the command-line client for the Claude API. On macOS, Homebrew installs it from Anthropic's tap:

```sh
brew install anthropics/tap/ant
```

Building from source is the second option, and it requires Go 1.26.11 or later:

```sh
go install github.com/anthropics/anthropic-cli/v2/cmd/ant@latest
```

Include the `/v2/` segment in the module path exactly as shown, and check your Go version first if your toolchain is an older one. Either route is an alternative to the `curl` install script offered for Linux, WSL and macOS.